**Q: I'm presenting to my team tomorrow. How does Anthropic itself sum up the difference between Claude skills and MCP?**

Anthropic's December 19, 2025 article on skills and Model Context Protocol (MCP) servers compares the two side by side. A skill is procedural knowledge. It teaches Claude how to do something and is best for workflows, standards and methodology. MCP is tool connectivity. It gives Claude access to something and is best for data access, API calls and external actions. For a memorable picture, the article uses a hardware store visit to fix a broken cabinet: MCP is like having access to the aisles, and a skill is like the employee who points you to the right supplies and shows you proper technique.